Prefix checks on Claude Fable 5.2 catch changes to the earlier parts of a conversation. Each request gets one, and it fails when two things happen together: `system`, `tools` or earlier messages were changed mid-conversation, and thinking blocks are then sent back. A failed check returns a 400 error. Claude Fable 5.2 looks for the same edits to earlier turns as Claude Opus 5.6, so code that passes the check on `claude-opus-5-6` doesn't have to be tested again before moving to `claude-fable-5-2`.